**Q: My shop has about nine months of sales data. I assume that's enough for the inventory-planner skill in Anthropic's small-business plugin to adjust my orders for the busy season?**

It isn't. The skill, published in the anthropics/knowledge-work-plugins repository on GitHub, applies seasonality only when there is at least a year of sales history. With a full year, it compares the coming period against the same period last year and adjusts. With less, it tells Claude to say so, make no adjustment and ask you about your season. Its reasoning is that a seasonal multiplier invented from nine months of data is "a guess wearing a suit," and that an owner knows their season better than a short history does.